Hiding or suppressing a material fact is only the first of five things to chart for one deceit claim in Anthropic's litigation-legal plugin. The defendant must also have had a duty to disclose and must have intended to defraud by concealing the fact in order to induce reliance. The plaintiff must have been unaware, would have acted differently had it known, and must show damages. The claim-chart skill's element templates offer this set, subject to confirmation against the controlling jurisdiction's law, as the baseline for fraudulent concealment.